Over a long planning chat, a wedding seating assistant resends the whole history each turn, and its developer wants only the new part processed. With Claude prompt caching on the Messages API, setting `cache_control` on the final block of each request achieves this, provided that each turn adds fewer than 20 blocks. Earlier content never changes, so the backward search from the breakpoint, called the lookback, finds the entry that the previous request wrote.

Suppose the first request has 10 blocks with the breakpoint on block 10, which writes an entry there. The second has 15 blocks with the breakpoint on block 15. No entry exists at 15, so the system walks back and hits the cache at block 10, processes only blocks 11 through 15 fresh, and writes a new entry at block 15. A turn that adds 20 or more blocks overshoots the window.